**HR-specific MCP integrations of the HR Plugin**

The README of Anthropic's HR Plugin lists three HR-specific categories of MCP integration, each with example tools. HRIS (human resources information system), with Workday, BambooHR and Rippling as examples, enables employee data, org structure and PTO balances. ATS (applicant tracking system), with Greenhouse, Lever and Ashby, enables candidate pipeline, interview schedules and offer tracking. Compensation, with Pave and Radford, enables market benchmarks and comp band data. The plugin's `CONNECTORS.md` file holds the full list of supported integrations.